**Comparing the Two Skills in Ad Library by Markifact**

The Claude plugin Ad Library by Markifact includes three components. One is a connector named Markifact, which connects to api.markifact.com. The other two are skills, named `ad-library` and `getting-started`, each described with a purpose and a note on when to use it.

| | `ad-library` | `getting-started` |
|---|---|---|
| Purpose | It searches public ad libraries through Markifact. | It teaches how to use the Markifact plugin. |
| When to use it | It is meant for competitor ad research. | It is meant for onboarding or guidance on the plugin's workflow. |
| What it covers | It covers the Meta Ad Library (Facebook and Instagram), Google Ads Transparency Center, TikTok Ad Library and LinkedIn Ad Library. | It covers discovering and running marketing operations, selecting connections and accounts, and working with files. |

The difference between them is one of subject. The `ad-library` skill is concerned with ads that other companies run, and it looks for them in public libraries. The `getting-started` skill is concerned with the plugin itself and explains how to operate it.

A marketer who wants to see what a rival is advertising on LinkedIn has a task that matches `ad-library`, since the LinkedIn Ad Library is among the libraries it names. A colleague who has just added the plugin and wants to understand how connections, accounts and files are handled has a question that matches `getting-started`.